Terminal-Bench 3 spending for three Opus models fell in one band in Anthropic's runs on Claude Managed Agents (August 27 to 28, 2026, `high` effort). Claude Opus 4.7, Claude Opus 4.8 and Claude Opus 5 each cost $8 to $15 USD per task on this terminal-agent benchmark, priced at list rates with the 5-minute prompt cache lifetime. Each model made 148 attempts, two runs of 74 tasks. For Claude Opus 4.7, 11 of those attempts ended at its output cap.